The `MaxIterations` setting puts a bound on the loop run by the Claude API Go SDK's beta tool runner, `BetaToolRunner`. It stays relevant when tools carry approval checks. Such a check sits in the tool's handler and returns an error that goes back to Claude as a `tool_result` with `is_error: true`; it stops that call's work. Bounding the loop is a separate job, so `MaxIterations` should be kept set.